# Briefing: the seven domain files suggested by the data-context-extractor skill

**Subject.** The data-context-extractor skill in Anthropic's Data Analyst plugin has a template for domain reference files, each of which documents the tables, metrics and query patterns of one area of data. The template recommends one separate file per common domain and suggests these names: `revenue.md`, `users.md`, `product.md`, `growth.md`, `sales.md`, `marketing.md` and `support.md`.

**Money and deals.** Billing, subscriptions, ARR (annual recurring revenue) and transactions are documented in `revenue.md`. The file `sales.md` takes CRM (customer relationship management), pipeline and opportunities, while `marketing.md` handles campaigns, attribution and leads.

**People and their activity.** Accounts, authentication and user attributes make up `users.md`. Feature usage, events and sessions are the subject of `product.md`. In `growth.md` the topics are DAU/WAU/MAU (daily, weekly and monthly active users), retention and activation.

**Customer service.** Tickets, CSAT (customer satisfaction) and response times belong in `support.md`.

**What each file looks like.** All of them follow the same Markdown template, which moves from Quick Reference through Key Tables, Key Metrics, Sample Queries and Common Gotchas, and ends with Related Dashboards if any apply.

**How much to write.** The template's tips discourage documenting everything. An author begins with the tables that are queried most and describes only the columns that matter, skipping obvious ones like `created_at`.